**Zoom GraphQL Playground**

The Zoom GraphQL Playground, at https://nws.zoom.us/graphql/playground, is a tool for working with the Zoom GraphQL API. As described in the GraphQL reference of the partner-built Zoom plugin for Claude, it provides an interactive query editor, auto-complete and syntax highlighting, query history, embedded documentation, and a schema explorer. Beta access is required to use it.